**About to run commands as the proxy's account with sudo. Any sudo setting to check first?**

Yes, `use_pty`. On the VM for Claude Code's self-hosted Agent Proxy (public beta), run this before any `sudo -u agent-proxy` command, where `agent-proxy` is the non-root account the proxy runs as:

```bash
sudo -l
```

Look for `use_pty` in the output. If it's listed, go ahead. If it's missing, open the sudo configuration with `visudo` and add this line:

```
Defaults use_pty
```

Do the check early in setup, since the example command that installs Claude Code for the account on Debian or Ubuntu is itself a `sudo -u agent-proxy` command.